**Memory, disposal and error handling in the Zoom plugin's production checklist**

The production checklist in the Zoom plugin's Video SDK Windows guide has items for memory, disposal and error handling. Under memory, it says to track and clean up all native handlers. Its disposal item calls for implementing `IDisposable` with a destructor/finalizer. For error handling, it says to wrap all SDK calls in try/catch.

```
[ ] Memory: Track and cleanup all native handlers
[ ] Disposal: Implement IDisposable with destructor/finalizer
[ ] Error Handling: Try/catch all SDK calls
```